# How to check a computer after deploying Claude Code's HIPAA example settings

The README for the HIPAA settings example in the anthropics/claude-code repository says to run these checks on one managed computer after deploying `settings-hipaa.json` as `managed-settings.json`, and again after every edit.

1. Confirm that the settings loaded, using the documented "Confirm the settings loaded" procedure.
2. Ask Claude to run a request to an unlisted host. It should fail.

   ```
   curl https://example.com
   ```
3. Ask Claude to run a request to your Git host, substituting it for the placeholder. An HTTP response should come back, because the host is in `sandbox.network.allowedDomains`, the list of hosts that sandboxed commands may reach.

   ```
   curl -I https://github.example.com
   ```
4. Confirm that your OpenTelemetry collector receives Claude Code events and that the `prompt` attribute of `user_prompt` events reads `<REDACTED>`.

**Reading step 3.** A response shows reach only. Running `git` against a private repository can still fail to sign in, since the file hides SSH keys, `~/.git-credentials`, `~/.netrc`, the GitHub token variables, and the `gh` configuration from sandboxed commands. The README also warns that a sandboxed command can send data to any allowlisted host, including other repositories on the same Git host, and that an approved plugin, MCP server, or hook runs outside the sandbox.

**If you also use server-managed settings.** Have an Owner add the same keys there. Do not remove the file from each computer afterward, because Cowork (local mode) reads only the managed settings on the computer.